# Review comments on a pull request that enforces Claude Approvals

A teammate's pull request edits the policy file for Claude Approvals, the GitHub check that reports who still has to approve a pull request. Its description proposes making the check required in all of the team's repositories, with **any source** allowed.

```diff
 # .claude/approvals.yml
 version: 1
-mode: observe
 rules:
   - purpose: "A change takes two people."
     paths: ["**"]
     verdict: { claude: comments, seats: 2 }
     advisory: [claude/code_review]
```

**On the deleted line.** This is correct, and no replacement line is needed. The `mode` key accepts `observe` or `enforce`, and leaving it out means `enforce`. Until now the check only showed what the policy would decide, normally passed, and Claude didn't approve. After the merge it can block, and Claude can approve where a rule allows that.

**On the merge queue.** Pull requests that are already open can hold on to a check that GitHub treats as passing until Approvals is rerun on them. Please hold them out of the queue until the reruns are done. Approvals evaluates some of the ones we miss later, which can start billed runs.

**On requiring it everywhere.** Please limit this. The check should be required only in a repository that has a root policy file on its default branch, or that a rule in the organization policy matches. In the others, a required check can block merges. Where it does apply, add **Claude Approvals** as a required status check on the default branch and each gated branch.

**On the source.** With **any source**, GitHub accepts a check named **Claude Approvals** from elsewhere. Select the Claude app that reported the check. If we script this through GitHub's API, the app's ID is `1236702`, and it goes in `integration_id` for a ruleset or `app_id` for a branch protection rule.